After extra-time matches, a football recap service written in Go receives JSON that ends mid-sentence. The logs puzzle the developer, because some broken replies are far shorter than the token cap and one is empty.

With structured outputs on the Claude API, `stop_reason: "max_tokens"` marks a response that the token limit cut off. Such a response can end before it reaches the limit, so its length is a poor clue. The output may be short, empty or incomplete, and it may fail to match the schema.

The repair is to send the request again with a larger limit. The API parameter is `max_tokens`, spelled `MaxTokens` in the Go and C# SDKs and `maxTokens` in Java and PHP. The recap service should read `stop_reason` first, raise `MaxTokens` and retry when it sees `max_tokens`, and parse the JSON only on `end_turn`.